**Newest Opus and newest Sonnet: which versions, and are the numbers different?**

The version number is the same for both. The latest Opus model is Claude Opus 5.6 (`claude-opus-5-6`), and the latest Sonnet model is Claude Sonnet 5.6.

Each of the two has its own documented breaking changes, behavior differences and feature support, so review the model you intend to call. Opus 5.6 is built for long-running agentic coding and knowledge work, and most workloads start there. Sonnet 5.6 offers speed and capability for well-scoped coding, agent and enterprise workloads, such as bug fixes or data analysis.

Before moving existing code to Opus 5.6, check the migration guide for its breaking changes. If your organization has a zero data retention (ZDR) arrangement, check the data retention requirements of Opus 5.6 before using it.